**Q: If Ask Aya helps a nanny negotiate on her own, why does NDWA still stress collective organizing?**

Ai-jen Poo, Co-founder and President of the National Domestic Workers Alliance (NDWA), argues that community achieves a different level of impact. Speaking with Anthropic about Ask Aya, NDWA's AI support tool built on Claude, Poo said that being connected to a collective voice for your workforce leads to a different outcome than what you can negotiate on your own. In Poo's view the difference shows up in two places: for the worker individually and for the whole workforce.